Priya, a support team lead, wants a short summary in Slack each weekday morning. She opens the daily-brief quickstart (`managed-agents/daily-brief` in the `anthropics/claude-quickstarts` GitHub repository) and finds channel IDs she doesn't recognize. She wonders whose workspace they belong to.

They are placeholders. The file she opened, `preferences.example.md`, is a template preferences file for the quickstart's agent, which runs on Claude Managed Agents as a scheduled deployment and posts a weekday brief to a Slack channel. The stand-in values include the Slack user ID `U0456789123`, the GitHub login `your-login`, the channels `C0345678912` (#example-brief), `C0123456789` (#example-support) and `C0234567891` (#example-escalations), and the repository `example-org/example-repo`. For the brief to cover her own work, Priya puts her real user ID, login, channels and repositories in their place.